An HR operations specialist receives a finished draft from counsel and needs to know which parts go into the handbook and which stay behind. Drafts from the `policy-drafting` skill in Anthropic's employment-legal plugin (repository anthropics/claude-for-legal) follow a template with a Core Policy, State Supplements, and an internal block that is removed before handbook insertion:

```markdown
## Drafting Notes (internal — remove before handbook insertion)

- **Jurisdictional scan:** [which states checked, which have variance]
- **Conflicts with existing handbook:** [none | list]
- **Law currently shifting:** [any state where this is in flux]
- **Review cadence:** [when to revisit — annual, or when X happens]
```

The notes record which states were checked, any clashes with the current handbook, where the law is moving, and when to revisit, either annually or when a given event happens. Only the core policy and supplements are handbook text.